Check every entry before switching on a Claude organization's IP allowlist. During the time it was off, a thief holding the right credential could have rewritten the list through the Admin API (beta) from any address, and the rewritten list is the one that gets enforced. The edit might let in the whole IPv4 space, or shut out all covered systems but the thief's own, production API traffic included for a Claude Console organization. Any credential that can replace the list carries this power.